**We changed a tool policy on an MCP server twice. The first log entry lists an attestation and the second has an empty array. Did we lose it?**

An empty array on the second entry is expected. In the Compliance API feed (GET `/v1/compliance/activities`), the `attestations` array on an `mcp_tool_policy_updated` activity lists the legal attestations given with that particular change, "safe_for_phi" being one example. If the request carried no attestation, the array is empty. An MCP server that already carries an attestation is not asked for it again, which explains why a later change to the same server can come with none. Read the array as what accompanied this one request, not as a summary of everything the server holds.